A Claude Code session leaves a transcript, stored as a top-level file matching `~/.claude/projects/*/*.jsonl`, and can leave companion files such as sidecars, recordings and tool results. After the retention cleanup sweep runs, the `claude_code.retention_sweep` OpenTelemetry event (v2.1.227 or later) reports deletions at both levels. For transcripts together with their per-session companion files, read `session_files_deleted`. For the transcripts alone, read `transcripts_deleted`. A skipped sweep reports neither count.